`TomlDecodeError(msg, doc, pos)` from Python's toml 0.10.2 is ported, under the run1-toml Translation Rulebook in anthropics/code-migration-kit-with-claude-code, with the same fields and the same construction sites:

```ts
class TomlDecodeError extends Error {doc: string; pos: number; lineno: number; colno: number}
```

The same mappings table narrows `load()`. The TypeScript version accepts only a string path or an array of paths. File-like objects get a `TODO(port)` marker and throw `TypeError`, because the parity scenarios, which compare the Python and TypeScript behavior, do not exercise them.